Apple Foundation Models, as a Claude Platform feature, carries beta status on every model. It is offered on the Claude API through the Messages API, where the status is Beta for all models, such as `claude-sonnet-5`, `claude-opus-5-6` and `claude-haiku-5-5`. Apps reach it with the Claude for Foundation Models Swift package, which targets the server-side language model API introduced in the OS 27 betas. APIs might change during the beta.